An organization that deploys AI agents is affected by AI acceleration in two ways, in Anthropic's account. The agents bring autonomy of their own, since they interpret goals, choose tools and carry out multi-step operations. The systems hosting those agents are also open to AI-accelerated offense in the same way as everything else the organization runs. Anthropic describes this double effect in "Zero Trust for AI agents," published May 27, 2026.